**Q: I pasted a Claude Agent SDK TypeScript snippet with a `for await` loop at the top of the file. Is there any project setup it needs?**

There is. A loop like the one below sits outside any `async` function, so it relies on top-level `await`:

```typescript
import { query } from "@anthropic-ai/claude-agent-sdk";

for await (const message of query({
  prompt: "Summarize the files in this directory",
  options: { cwd: "/work/session-a" },
})) {
  console.log(message);
}
```

You have two ways to satisfy that requirement. Either save the script with the `.mts` extension, or add `"type": "module"` to your `package.json`. One of the two is enough for Agent SDK scripts written in this top-level style.